# Five myths about evals in the Claude API skill

The `/claude-api build-eval` workflow builds a runnable eval for a Claude-powered app. Several beliefs about it are wrong.

**Myth 1: adopting the workflow means replacing our runner.** An existing eval runner stays where it is. It does have to be checked for the properties of the skill's `runner-scaffold.mjs` before the hillclimb loop (repeated rounds of changing the app and re-measuring) begins.

**Myth 2: a Python shop must install Node.** With no `node` or `bun` present, the runner is written in the project's own language. It produces `results.jsonl` rows, `traces/<id>_rep<k>.json` files and `errors.jsonl` inside `baseline` or `v<N>` directories, with fields as defined in `shared/evals/report/SCHEMA.md`.

**Myth 3: the harness sha secures the eval.** The sha that the runner records only detects changes in the files it digests. `node_modules/` is outside it, and so is anything not listed in `harness_paths`. When the loop allowlists the runner command for unattended rounds, the security boundary is that allowlist entry.

**Myth 4: every report has charts.** Trend charts belong to the full viewer, `build-report.mjs`, along with per-round diffs, click-through transcripts that render tool calls and attachments, and a sortable per-case table holding every metric's score and side-channel columns. Neither that script nor its `lib/` is extracted with the skill, so it is usually absent.

**Myth 5: any copy of the full viewer will do.** Only a `build-report.mjs` that sits beside `build-report-lite.mjs` under `shared/evals/report/` in the extracted skill directory may run. A file of that name found in the project, or copied there, is not executed. The lite builder is used instead.